A project stored at a path like `group/subgroup/project` on GitLab can't serve as a session's repository in self-hosted Claude Managed Agents. Repositories in GitLab subgroups are unusable there, and the cause is the rule for repository URLs: the server expects one owner and one repository name, as in `owner/repository`, with no additional level between them.